**Q: We're on Claude Enterprise and I want one call that shows what each person did in chat, Claude Code and Cowork. What comes back, and do I have to send a version header?**

Call List User Activity, `GET /v1/organizations/analytics/users`, with an API key that has the `read:analytics` scope. It is available to organizations on a Claude Enterprise plan. The `anthropic-version` header is accepted but optional.

The response carries `data`, an array of `AnalyticsUserActivity` objects. They include three per-product blocks: `chat_metrics` for claude.ai, `claude_code_metrics` for Claude Code and `cowork_metrics` for Cowork. Alongside those sit standalone counters such as `claude_apps_tagged_request_count`, `connector_file_download_count` and `connector_file_upload_count`, and each of these three can be null.

```
GET /v1/organizations/analytics/users?date=2026-09-01
```